One stubborn rule keeps breaking a migration at a regional bank's tooling team. The script renames an old vendor host across many rules for Claude, and all of them change except one, which returns `400` each time:

```text
the Bundle Domain is read-only
```

The Claude Tag API reports this as `domain_read_only`. A "Bundle Domain" is a domain entry, the rule in a Bundle that allows or blocks hosts, and this one is read-only. The error appears for an attempt to update such an entry and for an attempt to delete it, so switching the script to delete and recreate won't help.

The place to edit or remove the entry is claude.ai. If it isn't listed there, the team should ask its Anthropic account team. The Claude Tag API is in beta, limited to Claude Enterprise organizations, and uses the header `anthropic-beta: experimental-claude-tag-2026-10-21`.